**We're about to enable Resumable Messages on requests that already run on Claude message threads. Which stop reasons should I recheck in our handler?**

Recheck three: `max_tokens`, `server_timeout`, and `pause_turn`. When a message thread request enables Resumable Messages, which are in beta like message threads themselves, other steps apply after each of those stops.

The `pause_turn` branch deserves the closest look if you already have one. The standard procedure on a thread is to continue from the paused response's `id` with `"messages": []` and to replay the full conversation if that returns a 404 error. Don't assume that procedure carries over once Resumable Messages is enabled. Follow the Resumable Messages guidance for use with message threads, and gate your handler on whether the request has the feature turned on.